Claude Workload Identity Federation asks for an issuer URL, and for Idira Secure Workload Access (SWA) that URL is the trust domain's discovery URL minus the trailing `/.well-known/openid-configuration`. The discovery URL is the field `jwt.discovery_endpoints.oidc_discovery_url`. To read it, request the trust domain from the Secrets Manager API with these values:

```text
URL: https://<tenant-subdomain>.secretsmgr.cyberark.cloud/api/swa/trust-domains/<trust-domain-name>
Accept: application/x.secretsmgr.v2+json
Authorization: Token token="<Secrets Manager access token>"
```